Registering people for a Zoom meeting in a batch is covered by a different granular OAuth scope than adding one registrant. The Zoom plugin for Claude lists `meeting:write:batch_registrants` for batch registration and `meeting:write:registrant` for a single add. Getting a registrant maps to `meeting:read:registrant`, listing them to `meeting:read:list_registrants`, deleting one to `meeting:delete:registrant`, and updating a registrant's status to `meeting:update:registrant_status`. The plugin's scopes reference shows `:admin` and `:master` versions of all six.